The logs of a warehouse restocking agent show two kinds of crash. In one, the reorder function got `"2"` as text where it expected the number `2`. In the other, a mandatory product field never arrived. Each failure stopped the agent partway through its run.

Both symptoms are known risks of calling tools on the Claude API without strict mode: Claude might return an incompatible type or leave out a required field, which breaks the function and raises a runtime error. An agent can only be reliable if conformance to the schema is guaranteed. Strict tool use supplies that guarantee. The developer adds `strict: true` to the reorder tool's definition, and when the stop reason is `tool_use`, the input Claude produces follows the tool's `input_schema`, the JSON Schema that declares types and required fields.